**Questions and answers: the "Clinical Trials" listing in the Claude marketplace**

*Which product is listed as "Clinical Trials" on claude.com?*

That entry in the Claude marketplace is the Clinical Trials Connector. Its page is at claude.com/marketplace/plugins/clinical-trials-connector.

*How many tools come with the connector, and what are they called?*

There are six. In the order the listing presents them, they are:

1. `get_trial_details`
2. `search_by_eligibility`
3. `analyze_endpoints`
4. `search_investigators`
5. `search_trials`
6. `search_by_sponsor`

*What data can Claude reach through the Clinical Trials Connector?*

With the connector, Claude has access to ClinicalTrials.gov. The listing's short summary states the purpose in a single phrase: "Access ClinicalTrials.gov data".

*What is ClinicalTrials.gov?*

According to the connector's listing, it is a registry from NIH/NLM that covers FDA-regulated clinical studies, and those studies are conducted worldwide.

*Do all six tool names refer to searching?*

No. Searching appears in four of the names: `search_by_eligibility`, `search_investigators`, `search_trials` and `search_by_sponsor`. The two exceptions are `get_trial_details` and `analyze_endpoints`.

*Which tool names mention sponsors, investigators or eligibility?*

Sponsors appear in `search_by_sponsor`, investigators in `search_investigators`, and eligibility in `search_by_eligibility`.

*What action does the marketplace page offer?*

The "Clinical Trials" page carries an "Add to Claude" link, which opens in a new tab.